`BetaManagedAgentsSendSessionEvents` is the object that the Anthropic Python SDK returns when `client.beta.sessions.events.send` delivers a `user.define_outcome` event to a Claude Managed Agents (beta) session. Its `data` list holds a `BetaManagedAgentsUserDefineOutcomeEvent`, which carries the event `id` (prefix `sevt_`), the `outcome_id` (prefix `outc_`), and the `description`, `rubric`, `max_iterations` and `processed_at` values. An abbreviated result:

```python
BetaManagedAgentsSendSessionEvents(data=[BetaManagedAgentsUserDefineOutcomeEvent(
    id='sevt_011CakRYTKNkXJN7eh4kRs1r',
    description=...,
    max_iterations=5,
    outcome_id='outc_011CakRYTKNkJ83CBexcz13e',
    processed_at=...,
    rubric=...,
    type='user.define_outcome')])
```